AccuWeather®, the weather plugin for Claude listed in the Claude marketplace, has eight widget features. They are Current Conditions, MinuteCast™, Today/Tonight, Hourly Forecast, Daily Forecast, Historical Weather, Interactive Radar Map and Government Alerts. The listing gives a range for two of them: the Hourly Forecast covers 12 hours and the Daily Forecast covers 10 days.